The widest IPv4 block an organization can allow is a `/8`, and the widest IPv6 block is a `/32`. That puts `2001:db8::/32` exactly at the IPv6 limit and `203.0.113.0/24` well inside the IPv4 one. A lone address such as `203.0.113.5` is also valid, in either IP version. These rules define the entry format for the IP allowlist, the beta setting with which Claude Platform and Claude Enterprise organizations restrict access to trusted IP ranges.